**Q: Once Step 4 of the clinical-trial-protocol skill finishes, it goes straight on to build the final document, doesn't it?**

It doesn't. After Step 4 (protocol sections 9-12) completes successfully, the clinical-trial-protocol skill in Anthropic's anthropics/healthcare repository tells Claude to pause, display the Protocol Completion Menu and wait for the user's selection. Claude is to show that exact menu, without improvising or creating alternative options. Its three choices read:

```
1. 📄 Review Protocol in Artifact - click on the .md file above

2. 📄 Concatenate Final Protocol (Step 5)

3. ⏸️  Exit and Review Later
```

Option 1 pauses so the user can open the section files, option 2 runs Step 5, and option 3 exits with the sections saved.